An interactive fiction app builds each Messages API request by hand, and its developer suspects that the "story memory" feature quietly alters earlier turns. Reading every code path before moving to Claude Fable 5.2 would take days.

A test session finds the edits faster. Claude Fable 5.2 runs a prefix check on each request, and returns a 400 error when `system`, `tools` or earlier messages changed mid-conversation and thinking blocks are then sent back. For the test, the developer puts the beta value `thinking-binding-controls-2026-08-01` in the `anthropic-beta` header and sets `thinking.block_binding.prefix_mismatch_behavior` to `"drop_block"`, so affected blocks are dropped and the session continues. The app logs `input_transformations` while a story is played through, and each `prefix_binding_mismatch` entry marks an edit to fix.

This applies to code that assembles the `messages` array itself. Nothing changes where Claude Code, claude.ai, Claude Managed Agents or the Claude Agent SDK manages the history.